**A chat with no owner**

Carlos generates a monthly report that attributes each Claude chat to the person who started it. This month the job fails while reading an email address, on a conversation begun by someone who has since left the organization.

The report uses the `user` object in the Claude Compliance API's Get chat messages response (`GET /v1/compliance/apps/chats/{claude_chat_id}/messages`). It identifies the user who created the chat and has two fields:

```json
"user": {
  "id": "user_xyz456",
  "email_address": "user@example.com"
}
```

The whole object is null when two conditions hold together: the API key is restricted to one organization, and the creator is no longer a member of that organization. Carlos's key has that restriction, which accounts for the failure. His job should test `user` for null before reading `id` or `email_address`, and print a placeholder for such chats.